An island ferry operator has one agent updating a note on tide restrictions while another, in a separate sandbox, updates a note on crew rosters. Both notes belong to one shared collection, and the developer wonders whether the agents will trample each other.

They will not, provided each touches a different memory. The collection is a memory store, synced by the worker of each Claude Managed Agents self-hosted sandbox (beta). A conflict is narrowly defined: the same memory changed both in the store and in the sandbox since the previous sync. Different memories, or a change on one side only, do not qualify. Deleting counts as changing, though. If the roster agent's deletion of the tide note reaches the store while the other agent has edited its local copy, that is a conflict, and for a `read_write` store the worker settles it at the next sync.